To bring a draft such as a cold email, proposal summary, LinkedIn post or Slack message in line with a brand, Claude starts by finding the worked example nearest to that content type and noting its most active voice attributes. Formality, energy and technical depth are applied next. Two checks finish the job: the content must stay within the "We Are Not" boundaries, and it must use preferred terms with no prohibited ones. This five-step calibration comes from the before/after examples of the brand-voice-enforcement skill in the Brand Voice plugin by Tribe AI.